An internal "prompt of the month" page at a coffee roaster should credit the colleague whose cloud Cowork session it features and name the project. The developer reads both from the transcript download and gets `null` every time.

In the Compliance API for Claude Enterprise, the remote session messages response includes a `session` envelope, but three of its fields are always `null` there: `user.email_address`, `started_by_user` and `claude_project_id`. Their values come from the remote session list endpoint:

```bash
curl --fail-with-body -sS \
  "https://api.anthropic.com/v1/compliance/apps/sessions/remote" \
  -H "x-api-key: $ANTHROPIC_COMPLIANCE_ACCESS_KEY" \
  -H "anthropic-version: 2026-10-21"
```

Find the list entry whose `id` equals the session's ID and read the owner's email, the starter and the project from it. The envelope's `scheduled_task_id` needs no such lookup, since it has the same value on both endpoints.